**`thinking` and `redacted_thinking` after new `system` or `tools` values**

`thinking` and `redacted_thinking` blocks hold Claude's earlier reasoning in a conversation. With message threads (beta, server-stored conversations), changing `system` or `tools` requires a new thread, from a new beta tool runner or a new SDK thread helper. That change makes the existing blocks invalid on Claude Fable 5.2, Claude Mythos 5.2, Claude Fable 5.1, Claude Mythos 5.1, Claude Opus 5.6, Claude Opus 5.5, Claude Sonnet 5.6, Claude Sonnet 5.5 and Claude Haiku 5.5, and the create request can return a 400. Sending the conversation with every such block removed avoids the error; the model then replies without that reasoning.